Residents of an apartment block ask a C# building assistant when the gym opens and whether the guest parking is free. Both lookups are written. What remains is getting Claude to use them and printing what comes back.

The C# SDK's beta tool runner does that wiring: it runs tools when Claude calls them and manages the exchange. Create an `AnthropicClient`, pass `client.Beta.Messages.ToolRunner` a `MessageCreateParams` followed by the list of `BetaRunnableTool` objects, and consume the messages with `await foreach`. The resident's question goes in a `BetaUserMessageParam`.

```csharp
var client = new AnthropicClient();

var runner = client.Beta.Messages.ToolRunner(
    new MessageCreateParams
    {
        Model = Model.ClaudeOpus5_6,
        MaxTokens = 1024,
        Messages =
        [
            new BetaUserMessageParam { Content = "When does the gym open? Is guest parking free?" },
        ],
    },
    [gymHoursTool, parkingTool]
);

await foreach (var message in runner)
{
    Console.WriteLine(message);
}
```

The tools are the second argument, and `MessageCreateParams` is the version from `Anthropic.Models.Beta.Messages`.